**Fields of a Claude Tag channel object**

`type: "slack_channel"` marks a channel response from the Claude Tag API (beta, Claude Enterprise organizations only). Its other fields are:

- `id`: the channel's `slch_` ID
- `slack`: `workspace_id` and `channel_id`
- `settings`: `enabled`, `instructions`, `model`, `environment_id`, `guest_policy`, `reply_mode`
- `sources`: the origin of each of those settings, under the same keys, in a read with `include_inherited` set to `true`
- `created_at` and `updated_at`: timestamps such as `2026-10-19T16:24:38Z`